Version 2.1.333 is the earliest release of the Claude Code extension for VS Code in which its redesigned chat panel and sessions list work. Anyone running 2.1.333 or a later version of the extension can use the redesign, which Anthropic announced in its changelog on December 7, 2026 under the name New Look.